A mid-conversation model switch, for many pairs of Claude models, drops the thinking that the earlier model produced. The model taking over continues the conversation without that reasoning. The loss applies to many pairs, not necessarily every pair, and it comes on top of a prompt cache that starts over. On the Claude API this is one of the reasons to choose the model once per conversation and to change effort when a turn needs more or less work.